**How to pace requests using Claude API rate-limit headers**

A client of the Claude API that receives HTTP 429 (`rate_limit_error`) can learn from the response headers what happened and when to try again. The steps below apply to any language.

1. **Read your limits.** Headers matching the pattern `anthropic-ratelimit-*-limit` report the rate limits that apply to you.
2. **Read what is left.** Headers matching `anthropic-ratelimit-*-remaining` report the quota you still have. Log them beside the limit headers so that both numbers are available when you investigate.
3. **Consider all three throughput measures.** A 429 can come from too many requests per minute (RPM), too many input tokens per minute (ITPM) or too many output tokens per minute (OTPM). A job that sends a small number of very long prompts can exceed ITPM while staying under RPM, so counting requests alone is insufficient.
4. **Honor `retry-after`.** Its value is a number of seconds. With `retry-after: 20`, hold the request for 20 seconds before resending.
5. **Account for SDK retries.** The Anthropic SDKs already retry 429 and 5xx errors on their own, using exponential backoff, meaning that the wait grows with each attempt. The default is `max_retries=2`. A 429 that reaches your code through an SDK with default settings has therefore been retried already, and any retry loop you add sits on top of those attempts.

If you call the API over raw HTTP without an SDK, the waiting and retrying in steps 4 and 5 are yours to implement.